The LogMeIn Resolve connector for Claude can turn a resolved issue into a Knowledge Base article, according to its Claude marketplace listing. Resolve is an endpoint management and remote monitoring platform for IT teams and managed service providers. The connector's Knowledge Base tools include `create_kb_document`, `create_kb_draft`, `create_kb_folder`, `delete_kb_document`, `delete_kb_draft` and `delete_kb_folder`.